**Q: I've got the list of people sharing their screens in my Zoom React app. How do I actually show one of those shares?**

Use `ScreenSharePlayerComponent` from `@zoom/videosdk-react`, the official React SDK for Zoom Video SDK. It renders a screen share stream and takes a `userId` prop identifying whose share to display. The IDs come from the `useScreenShareUsers()` hook, which returns the users currently sharing their screen. To show the first sharer:

```tsx
const screenshareusers = useScreenShareUsers();

<ScreenSharePlayerComponent userId={screenshareusers[0]} />
```

The prop differs from the one on `VideoPlayerComponent`, which takes a whole participant object through `user`. Screen share players also need to sit inside `ScreenShareContainerComponent`, the required container for them.